A medical writer sees something odd in the part of a generated protocol covering intervention details and wants to find the instructions that produced it. The draft came from the clinical-trial-protocol-skill in the anthropics/life-sciences repository, where every workflow step follows its own subskill, a markdown instruction file. The mapping tells him where to look:

```
Step 0: references/00-initialize-intervention.md
Step 1: references/01-research-protocols.md
Step 2: references/02-protocol-foundation.md     (sections 1-6)
Step 3: references/03-protocol-intervention.md   (sections 7-8)
Step 4: references/04-protocol-operations.md     (sections 9-12)
Step 5: references/05-concatenate-protocol.md    (final concatenation)
```

Intervention details live in sections 7-8, so his file is `references/03-protocol-intervention.md`. A question about assessments, statistics or operations would point to the Step 4 file instead, and a question about how the pieces were joined would point to Step 5.